Release manager Ingrid is trying to clear the merge queue before Friday. One GitHub pull request, written by her teammate Rafael, has a failing check, and she wants Claude to work on it. Rafael mentions that he switched the helper off for himself months ago.

The helper is PR Steward, a Claude Code feature, and each person has their own option for it. When a pull request belongs to a teammate whose own option is **Off**, that setting keeps PR Steward from starting, and the request should come from the teammate. Ingrid's step is to ask Rafael to post the command on his pull request:

```
@claude steward
```

On github.com, Rafael needs write access, and he should post it as a new top-level comment with the command at the start.